A grant-writing assistant waits 15 to 30 minutes between a writer's replies, so its developer lengthens the cache lifetime to an hour. He edits the request-level setting and forgets the tag on the system prompt.

On the Claude API, the explicit `cache_control` marker on a block and the top-level field for automatic caching each default to a 5-minute TTL (cache lifetime). His edit puts a 1-hour automatic entry after a 5-minute marker, which breaks the rule that longer TTLs must come first. Both places need `ttl: "1h"`:

```json
{
  "cache_control": {"type": "ephemeral", "ttl": "1h"},
  "system": [
    {"type": "text", "text": "<static prompt>", "cache_control": {"type": "ephemeral", "ttl": "1h"}}
  ],
  "messages": [...]
}
```

The reverse mix is allowed: a 1-hour marker on the system prefix can be followed by a 5-minute automatic tail.